**Four misconceptions about Claude Cowork after the move to unified Claude**

Unified Claude puts chat and Claude Cowork in a single conversation. People who used Cowork separately, or who use Claude Code, may misread what changed.

**"My old Cowork tasks are gone."** They are listed in **Recents** (claude.ai/chats) alongside your chats, and they open as before so that you can continue them. Search doesn't include older Cowork tasks, but you can find them by name in **Recents**. On Enterprise plans, tasks that ran on your computer open read-only if the **Cowork** setting is off for your role or your organization.

**"I have to set everything up again."** Connectors, skills, artifacts, and files carry over for previous Cowork users. Cowork's features work from any conversation, apart from the unified experience's limits. In incognito chats, for example, Claude can't create files or run code.

**"My local folders and controls were removed."** In Claude Desktop, the folder where Cowork saved its work remains, and **Settings** shows it as **Storage folder**. **Trusted folders** lists the folders you gave Cowork access to. The model picker and the Code tab haven't moved.

**"Cowork picks up whatever Claude Code has in `~/.claude`."** It doesn't read the Claude Code CLI's `~/.claude` directory on your machine. Cowork loads the connectors, skills, and plugins enabled for your claude.ai account, and it syncs them at session start. A skill or plugin that exists only in `~/.claude` has to be added in **Customize**, **Plugins**, or **Explore**, whichever your sidebar shows.